A freelance contractor has been hired to add captions to a client's Windows video tool. Before quoting a delivery date, she wants to send the client a short list of what has to be in place on their side, so that she does not finish the code and find that it cannot run.

The list is short. The Windows Video SDK example on live transcription in the partner-built Zoom plugin, kept in Anthropic's knowledge-work-plugins repository, names two prerequisites for this real-time speech-to-text feature. Live transcription must be enabled for the session, and there must be a valid Zoom account that has the transcription feature.

One condition concerns the session and the other the account, so the contractor asks the client about both. The example's C++ code adds a check at run time: it calls `canStartLiveTranscription()` and prints "Cannot start transcription" if the answer is false.